**Does one non-ZDR feature change the others?**

An organization using Claude Platform features that are eligible for zero data retention (ZDR) can try server-held conversations without affecting its use of those features. The requests that hold a conversation on the server, however, fall outside ZDR eligibility. They are the Messages API calls to `/v1/messages` that include `thread`, which belong to the beta feature named message threads.